# Editing Review: A Draft Summary of Anthropic's Privacy Position

A writer produced this two-sentence summary of how Anthropic deals with privacy and asked for a review.

> "Anthropic reviews privacy laws and what its customers need. Its Privacy Policy explains how it handles consumers' personal data."

**Comment 1: the setting is missing.** The first sentence omits the frame for Anthropic's assessment. Anthropic evaluates privacy laws and customer needs in what it calls the unique context of artificial intelligence and large language models. Add that qualifier.

**Comment 2: only one of three resources appears.** The Privacy Policy is one place where Anthropic explains its handling of personal data. The Data Processing Addendum and Help Center articles are the other two, and the summary should name all of them.

**Comment 3: the processor case is left out.** The draft mentions consumers only. Anthropic's materials cover personal data that consumers provide directly, and they also cover cases in which Anthropic is a processor, meaning that it handles personal data for one of its customers.

**Revised text:**

> "Anthropic assesses privacy laws alongside its customers' needs, within the particular context of AI and large language models. Its Privacy Policy, Data Processing Addendum and Help Center articles explain how it handles personal data, both when the data comes straight from consumers and when Anthropic serves as a processor for its customers."